A Snowflake customer that wants Claude inside an application or workflow of its own can add it while the data remains in Snowflake. The access controls already in place apply automatically, according to Snowflake's listing on the Claude Marketplace. The route that the listing gives for building these custom AI applications is Snowflake's inference API.